Registering your bucket with the Claude Platform Admin API worked, but a later request comes back with status 401. During customer-owned storage setup on Google Cloud Storage (Enterprise Frontier Safeguards, in beta), the response to that status is to obtain a fresh credential. The credential in question doesn't last long: it is the short-lived access token with the `org:admin` scope that authenticates every request in the setup, whether cURL, the `ant` CLI or an Anthropic SDK sends it.